Getting CRM history, public signals and a seller's notes onto one page does not require designing a format from scratch in Claude Cowork. A ready-made skill already has that structure and can look into either a company or an individual to surface sales intel a rep can act on. Its name is `/account-research`, and it is one of the prospecting skills in the Sales plugin. Users whose admin manages plugins may not have that plugin yet.